Two equal columns of 4680 or three equal columns of 3120 fill the 9360 DXA available on a Letter-size page with 1-inch margins, DXA being the twentieths-of-a-point unit used for widths in the `docx` JavaScript library. Written on a `Table`, the values are `columnWidths: [4680, 4680]` for two columns and `columnWidths: [3120, 3120, 3120]` for three. These precomputed widths are provided in `docx-js.md`, the docx skill tutorial of the resume-generator demo in anthropics/claude-agent-sdk-demos.